`agents.create`, `agents.get`, `agents.list`, `agents.update` and `agents.archive` form the complete set of agent permissions in Google Cloud IAM for Claude Models on Google Cloud (Anthropic managed). The set has no delete member, since deleting an agent is not possible. Archiving is, through `POST /v1/agents/{agent_id}/archive`. Agents differ here from sessions, environments and vaults, each of which has an `archive` permission and a separate `delete` permission, such as `vaults.archive` and `vaults.delete`.